The first memo Claude Cowork drafted for Elena, a litigation associate, was sound but didn't read like her group's work: different headings, a different way of citing, a stiffer tone. She also read all of it with equal suspicion, having no idea where the weak spots were.

Two small changes improve the next draft. Elena drops a memo she likes into the working folder, the local folder she selected with **+ Add folder** in the Claude desktop app, and Claude matches its structure, citation style and voice. She also adds this line to her prompt:

```
flag anything you're not confident about
```

The flags tell her where to look first when she reviews the draft.